Keeping customers eligible for zero data retention (ZDR) apart from ineligible ones means giving each group its own container, and the platform determines which kind:

- Azure subscription: Microsoft Foundry, with eligible customers in one that has Legacy ZDR. Send your Anthropic account team the subscription IDs.
- AWS account: Amazon Bedrock. Send the account IDs.
- Google Cloud project: Claude Models on Google Cloud (Google managed). Send the project numbers and say which group each serves.
- Workspace: the Claude API, Claude Platform on AWS, and Claude Models on Google Cloud (Anthropic managed).